Two developers at a ferry-booking company, one writing Java and one writing C#, disagree over how to reach their rebooking agent on AWS. Each has copied a client path from a general tutorial, and the paths don't match.

For Claude Managed Agents on Amazon Bedrock, which is in beta, the names below are the right ones even where the other Claude Managed Agents guides show something different:

| Language | Agents | Sessions |
| --- | --- | --- |
| Python, TypeScript | `client.beta.agents` | `client.beta.sessions` |
| C# | `client.Beta.Agents` | `client.Beta.Sessions` |
| Go | `client.Beta.Bedrock.Agents` | `client.Beta.Bedrock.Sessions` |
| Java | `client.beta().bedrock().agents()` | `client.beta().bedrock().sessions()` |
| PHP | `$client->beta->agents` | `$client->beta->sessions` |

So a mismatch between the two codebases is expected. The Java developer's path includes a `bedrock()` step, as Go's includes `Bedrock`, while the C# developer goes straight from `Beta` to `Agents` or `Sessions`.